**Q: How does Canopy's build plan stop the frontend and backend from disagreeing about API types?**

Both sides draw on one shared contract. The Canopy build plan, from Anthropic's archived anthropics/riv2025-long-horizon-coding-agent-demo repository, names the shared/ package as the foundation of the app, with the instruction "write FIRST, never drift." That package, published in the workspace as @canopy/shared, holds the Zod validation schemas that define the API.

Each side then has a rule. The backend's Lambda handlers import from @canopy/shared for validation, with "no duplicate types." The frontend API client is typed against shared/endpoints.ts, the route map of typed requests and responses, with "no freestyle types." Neither layer is meant to define its own version of a request or response shape.